**Q: Surely the hill-climb HTML report gets generated once, at the very end? Until then I figured the table in `narrative.md` was everything.**

It is rebuilt every round. In the claude-api skill's `/claude-api hillclimb` loop, where you change a Claude app, rerun the eval and compare scores, each round updates two views. The status table at the top of `narrative.md` is the per-round record, with a row giving the change, the scores and the performance figures. The HTML report is regenerated alongside it so that you can drill into the results visually whenever you want to.

Neither one replaces the other. The report is built from `.claude/hillclimb/<flow>/` once the round's runner has exited, so it stays current through the whole loop.